# Troubleshooting: `` `tool_result` blocks must come before other content ``

**Applies to:** Claude API requests to the Messages API that use async tools. A request uses async tools if it has the wait tool, a running result, or a late result. A running result is a `tool_result` block with `status: "running"`. A late result is a further `tool_result` for a call that was first answered with a running result, such as a progress update or the call's final output.

**Symptom:** The request fails with HTTP status 400 and error type `invalid_request_error`, and the message contains `` `tool_result` blocks must come before other content ``. The API rejects the request before it calls Claude, so there is no response from the model to inspect.

**Cause:** Something other than a tool result, for example a text block or an image, sits ahead of a late result in `messages`.

**Diagnosis:** Find the late result and look at what comes before it. The repair differs according to which message holds the offending content, so settle that question first.

**Fix when the content shares a `user` message with the late result:** Reorder the blocks of that message so that its `tool_result` blocks lead and the text or image follows them.

**Fix when the content has a `user` message to itself, directly ahead of the late result:** There are two options. Relocate the content so that it comes after the results, or remove it from the conversation if Claude doesn't need it.

After either edit, check that no text or image precedes the late result, and send the corrected request.